**I wrote a benchmark.json by hand for skill-creator, and the viewer shows blanks and zeros even though my data is in the file. What went wrong?**

Check the field names and the nesting. The viewer in Anthropic's skill-creator skill reads the field names of `benchmark.json` exactly, and `schemas.md` names two mistakes that make it show empty or zero values. One is writing `config` instead of `configuration`. The other is putting `pass_rate` at the top level of a run instead of nesting it under `result`. The relevant parts of a correct run entry look like this:

```json
{
  "configuration": "with_skill",
  "result": {
    "pass_rate": 0.85
  }
}
```

For this reason the reference says to always consult the schema when generating `benchmark.json` manually.